At a regional logistics firm, the network engineer gets a request from the software team. They run an MCP server on an internal machine and want Claude to connect to it. The engineer does not want to open a port on the firewall for incoming traffic, and he does not want to give the server a public address.

MCP tunnels, which Anthropic announced as a research preview on May 19, 2026, address this case. They connect Claude to MCP servers that live inside an organization's private network, and they do so "without opening inbound ports or exposing services to the public internet." Both of the changes the engineer wants to avoid are therefore unnecessary: the inbound ports stay closed, and the server is not published. The preview is for API accounts, and the firm needs to request access before it can use a tunnel.